A video editor at a training company receives two files from a Zoom capture tool: `video.yuv` with the pictures and `audio.pcm` with the sound. He wants to check the sound first and then produce one playable file.

The Raw Recording guide in the Zoom plugin, a partner-built Claude plugin in Anthropic's knowledge-work-plugins repository, covers both steps. Raw PCM audio, meaning uncompressed samples, plays with `ffplay` when it is told the format `s16le`, the rate `32000` and one channel:

```bash
ffplay -f s16le -ar 32000 -ac 1 audio.pcm
```

To merge, he gives `ffmpeg` both inputs, each preceded by its format options, and encodes video with `libx264` and audio with `aac`, adding `-shortest`:

```bash
ffmpeg -video_size 640x360 -pixel_format yuv420p -f rawvideo -i video.yuv \
       -f s16le -ar 32000 -ac 1 -i audio.pcm \
       -c:v libx264 -c:a aac -shortest output.mp4
```